A solo practitioner who handles patents and trademarks for local manufacturers has just installed IP Legal, the intellectual property (IP) plugin listed in the Claude marketplace. He wonders how it is supposed to know anything about the way he works, since he has told it nothing yet.

The answer is the plugin's `cold-start-interview` skill. It runs an interview to learn the user's IP practice and then writes a practice profile, the record of that practice. The skill is meant for first install, when the practice profile is missing or still contains placeholders, which is exactly his position. He runs the interview, answers its questions, and ends up with a written profile.

The same skill also serves for re-onboarding later. If he only wants to change one thing in the profile, the plugin's separate `customize` skill does that without repeating the whole interview.